**Metrics by report type, side by side**

The performance-report skill, part of the Marketing plugin in Anthropic's knowledge-work-plugins GitHub repository, recognizes five report types: campaign (one specific campaign), channel (email, social, paid, SEO and so on), content performance, overall marketing (a weekly, monthly or quarterly cross-channel summary) and custom (a scope set by the user). The table shows the metrics that it lists. CTR is click-through rate, CPA is cost per acquisition, ROAS is return on ad spend, ROI is return on investment, CPC is cost per click and CPM is cost per thousand impressions.

| Report | Metrics listed |
|---|---|
| Campaign | Impressions and reach; CTR; conversion rate; CPA; ROAS or ROI; total conversions, signups or leads |
| Channel: paid | Spend; impressions and clicks; CTR; CPC and CPM; conversions and CPA; ROAS |
| Channel: email | Emails sent, delivered and bounced; open rate; click-through rate; unsubscribe rate; conversion rate |
| Channel: social | Impressions and reach; engagement rate (likes, comments, shares); follower growth; click-through rate; top-performing posts |
| Channel: SEO/organic | Organic sessions; keyword rankings (movement); pages indexed; backlinks acquired; top-performing pages |
| Content performance | Pageviews and unique visitors; time on page; bounce rate; social shares; conversions attributed to content; top and bottom performers |
| Overall marketing | Total leads generated; marketing qualified leads (MQLs); pipeline contribution; customer acquisition cost (CAC); channel-by-channel summary |

Click-through rate appears in four of these lists: campaign, paid, email and social. The campaign and paid lists share CPA and ROAS, but spend, CPC and CPM appear only under paid. The social and SEO lists single out top performers, while the content list asks for both the top and the bottom performers.